"Getting Started with Claude Design", an on-demand Anthropic webinar, is introduced with Anthropic's view of where teams stand with the product. Its page says that most teams either don't know when to use Claude Design or haven't done the one setup step that makes every output follow their company's brand guidelines. That step is importing their design system. The session is described as covering both gaps.